**Basic instructions inline, advanced cases behind links**

A simple edit to a DOCX file needs one line of guidance, whereas tracked changes call for a separate guide. An Agent Skill can serve both by stating the basic instruction in `SKILL.md`, its main file, and labeling links with the situation they cover:

```markdown
For simple edits, modify the XML directly.

**For tracked changes**: See [REDLINING.md](REDLINING.md)
**For OOXML details**: See [OOXML.md](OOXML.md)
```

Unless the user's request involves tracked changes or OOXML specifics, Claude leaves those two files unread. The name for this arrangement is the conditional details pattern.